Dana graduated from law school last week and has a stack of outlines, an exam date and no idea what to open on Monday morning. She wants something that tells her what to study each day and changes when her results change.

The Law Student plugin in Anthropic's GitHub repository anthropics/claude-for-legal has a skill for this, called `study-plan`. It builds or updates a long-term study plan for bar prep or for other exam prep. The plan has phases, subjects weighted by weakness and a daily session schedule, and it adapts to the session history kept in `study-plan.yaml`.

Dana can start it directly:

```
/law-student:study-plan
```

The skill is also meant for plain requests such as "build a study plan", "plan my bar prep", "schedule my studying" or "how should I study for [X]".